**`off reason=variable_off`**

In a Claude Code self-hosted runner's log, `variable_off` at the end of the `auto mode server check` line points to the `CLAUDE_CODE_AUTO_MODE_SERVER` variable. Remove it where it is set, such as your wrapper script, the runner's environment variables, or the `env` setting. If you turned it off because of a proxy or gateway, first have that proxy or gateway pass auto mode's server-side review through. Self-hosted environments are in public beta on Team and Enterprise plans; the check needs v2.1.341 or later on runner and session, and its wording can change in any release.